**Agent versioning in Claude Managed Agents, shown on a research desk**

Giving an existing agent a fuller prompt and a new tool does not require creating a second agent, because Claude Managed Agents keeps agents under versions. Anthropic's research-desk workshop (cwc-workshops on GitHub) demonstrates this in Act 2, "Staff the desk". The agent that participants said hello to in Act 1 gains its full prompt along with the dispatch tool, and both arrive as a new version of that same agent. The agent upgraded in this way is the desk's head of research.